**Reporting repeated search failures in Claude Code**

Once Claude says that searches are failing, a bug report needs ripgrep's own error, because ripgrep is the program behind Grep and Glob. The message involved is `The search failed, so this is not a "no matches" result`. Reproduce the problem in four steps:

1. Start a new session from your shell with the failing session's flags, plus one debugging flag.
2. Repeat the request that triggered the failure.
3. After another failure, look in the log for the line holding `rg error (signal=`.
4. Attach that line when you report the problem.

The flag for step 1 is `--debug-file claude-debug.log`, and the log for step 3 is `claude-debug.log`.